**What should be in place before I move our self-hosted Claude Managed Agents sandboxes on GKE from Agent Sandbox `v1alpha1` to `v1beta1`?**

Check five things first. Your self-hosted server must already run the latest release. You need that release's archive, and its images must be pushed to your registry. Helm must be either Helm 3 or Helm 4.1.1 or later, so a Helm 4 version older than 4.1.1 doesn't qualify. The account that runs the commands needs cluster administrator rights. Finally, if an automated sync such as Argo CD's manages these resources, turn it off, and leave it off until the source it syncs from matches the changes you made during the move.